**Agents, deployments and environments in Claude Managed Agents all have an `.updated` webhook. Memory stores don't. Oversight I should report?**

It's not an oversight. The absence of a `memory_store.updated` webhook type is deliberate. Memory stores send webhooks only when they are created, archived or deleted (`memory_store.created`, `memory_store.archived`, `memory_store.deleted`), while individual memories and memory versions emit no webhook events at all.

To follow changes at the level of a single memory, poll the memory-versions endpoints. In practice your integration has two parts: the webhook handler covers the lifecycle of the store, and a polling job picks up changes to the memories inside it.